**Shared request defaults that collide with a summary request**

Applications often build every Claude Messages API call from one set of defaults. If those defaults turn on context editing or threshold compaction, the `context_management` field has to be dropped from any call that asks for a summary on demand, because the two can't share a request. After the signed summary block enters `messages`, requests carrying it can't run threshold compaction (`compact_20260112`) either. Both limits belong to on-demand compaction, the beta feature requested with the `compaction` parameter and the `compact-2026-09-04` header.